**Laboratory Evaluations and Special Assays Compared**

Section 8.1 (Efficacy Assessments) of FDA-Clinical-Protocol-Template.md, the protocol template in the clinical-trial-protocol skill of the anthropics/healthcare repository, names six kinds of procedure that a protocol may list as applicable. They are physical examination; radiographic or other imaging; biological specimen collection and laboratory evaluations; special assays or procedures; questionnaires or other instruments for patient-reported outcomes, such as a daily diary; and procedures done as part of regular standard of clinical care. Two of them involve specimens, and their instructions partly overlap.

| Item requested | Laboratory evaluations | Special assays |
|---|---|---|
| What is named | Specific test components | Specific assays (category examples: immunology assays, pharmacokinetic studies, flow cytometry, microarray, DNA sequencing) |
| Estimated specimen volume and type per test | Yes | Yes |
| Assignment of work when several laboratories are used | Yes | Yes |
| Preparation, handling, storage, shipment | Brief, with detail in the MOP | Brief, with detail in the MOP |

The MOP is a separate study document. More generally, the template wants procedures discussed at a high level, lets detail sit in a MOP or SOP, and keeps visit-by-visit timing in Section 1.3, Schedule of Activities (SoA).

Three further requests appear under laboratory evaluations. Methods should permit longitudinal and cross-sectional comparison, for instance one consistent method throughout the study or a single central laboratory for a multi-site study. Compliance with the Clinical Laboratory Improvement Amendments (CLIA) of 1988 should be addressed, with a brief explanation if compliance is not required. The protocol should also say whether tests such as diagnostics are being developed concurrently or are commercially available.

Across all procedure types, 8.1 asks authors to justify sensitive procedures (provocative testing or deception, for example) and to note variability-reducing approaches such as centralized laboratory assessments.